A busy student at a consumer protection clinic generates a briefing for his professor and is tempted to forward it untouched. The dates and task list match his notes, so it seems finished.

The internal template of the `status` skill, in the legal-clinic plugin of Anthropic's anthropics/claude-for-legal repository, ends with a note aimed at this moment:

```markdown
[AI-ASSISTED DRAFT — student should revise the assessment section especially;
that's your thinking, not a summary of notes]
```

The part it points to is "Student's assessment," which covers how the case is going, including strengths, concerns and strategic questions. The template describes it as the place "where the student's thinking shows." The skill says a draft can scaffold this part but can't write it. After running `/legal-clinic:status internal`, he should rework that section with his own view of the case before it reaches the professor.